**Q: What should the request look like right after a `compaction` block if one async tool call hasn't returned? I'm on a message thread and tempted to turn compaction off.**

Leave compaction on and remove the thread. This applies to a message thread (Messages API beta) that sends the `compact_20260112` edit, in the single form that compaction at a token threshold permits on a thread. With a call still running at the block, the request changes like this:

- Omit `thread` and send the full conversation.
- Keep sending the `compact_20260112` edit.
- Retain the messages that came before the `compaction` block, and pass the block back after them.

Continue without `thread` until a later `compaction` block has a summary and no call running at it. The next thread starts from that block alone.